Noor is building an internal page that previews the opening request an agent receives each time it starts work for her architecture firm. She has to decide which kinds of material the preview should be able to show.

Her data comes from the `anthropic_beta_deployment` data source in the Anthropic Terraform provider, a public beta. A deployment is a configured instance of an agent, and its `initial_events` are the events sent to each session immediately after creation. The opening request is under `initial_events.user_message.content`, an array of content blocks for the user message. The block attributes are `document`, `image` and `text`, all read-only, so the preview needs to handle those three kinds. She can see the messages with:

```hcl
data "anthropic_beta_deployment" "drafting" {
  deployment_id = var.deployment_id
}

output "user_messages" {
  value = data.anthropic_beta_deployment.drafting.initial_events[*].user_message
}
```